An epidemiologist keeps his database access key in a notes file and hesitates to hand it to Claude. His question is where the key would go and whether it would be attached to every web request Claude makes.

When he saves an API key for a site that a Claude Science plugin uses, Anthropic stores the key securely. It adds the key only to the requests that his plugins are allowed to make to that site, so requests to other sites don't carry it. He saves it in **Settings > Capabilities** by selecting **Manage** next to **Credentials**, then **Add key** next to the site, pasting the key, and selecting **Save key**. On Team and Enterprise plans, an Owner has to turn on **API keys for plugins** in **Organization settings > Capabilities** first and allow the site if it's waiting.